**Some rows in Claude's batch prices say "retired." Does that mean the model is gone everywhere?**

Not necessarily. A model marked retired in the Message Batches API prices may still be available on other cloud platforms. Four models carry the label, and each comes with its own exception:

| Model | Retired, except on |
| --- | --- |
| Claude Opus 4.1 | Claude Models on Google Cloud (Google managed) and Bedrock |
| Claude Opus 4 | Claude Models on Google Cloud (Google managed) |
| Claude Sonnet 4.5 | Amazon Bedrock (bedrock-runtime) |
| Claude Sonnet 4 | Claude Models on Google Cloud (Google managed) |

Check the specific model against the specific platform you use, since Opus 4.1 is the only one of the four with an exception on both Google Cloud and Bedrock.